An empty reply is not a free reply on the Claude API. A request that generates nothing still stores its prefix in the prompt cache, and that write is charged at the usual cache-write rate, reported under `cache_creation_input_tokens`. Output tokens are the only part that comes to zero. What the developer buys is speed: the next real request reaches its first token sooner (lower TTFT). Those are the economics of pre-warming with `max_tokens: 0`.